5,000 characters is the longest prompt that a link into the Claude Code extension for VS Code can pass without being turned away for length. The cap was added on November 30, 2026 in Claude Code 2.1.333, which began rejecting any prompt above it. It applies to links that use the address `vscode://anthropic.claude-code/open`.